# How to set up a skills repository for Claude Tag

These steps give Claude Tag a GitHub repository of skills (instructions for using a tool or following a process) that syncs automatically and that Claude can send pull requests to.

**1. Create the repository.** Make it private or internal, and lay it out as a Claude Code plugin marketplace: a `.claude-plugin/marketplace.json` file at the root listing every plugin, plus one folder per plugin. Each plugin bundles one or more skills. Public repositories can't be selected in step 2, so fork a public one into a private repository first.

**2. Register it as a plugin marketplace.** A github.com repository requires the GitHub connector to be enabled for your organization. Open **Organization settings > Plugins & skills**, click **Add**, and choose **Sync from GitHub**. If your organization settings show **Policy** as its own page, the path is **Plugins**, then **Add plugins**, then **Sync from GitHub**. Select the repository, confirm that **Sync automatically** is on, and click **Create**.

**3. Give Claude write access.** The Claude GitHub App must already be linked to your GitHub organization. Go to `claude.ai/admin-settings/claude-tag`, and under **Claude's access** open a bundle from the **Bundles** tab. In the bundle's **What's in it** section, select **Add**, then **Repository**, and pick the skills repository.

**4. Add the plugins.** Staying on that bundle's page, select **Add**, then **Plugin**, and pick each plugin from the new marketplace. Syncing alone puts nothing in the bundle; a plugin is included only once you add it. The bundle's plugins then apply wherever the bundle applies.

**Check the result.** The **What's in it** table should now list the repository and each plugin, with **Repository** or **Plugin** shown as the row's type.